A backend developer has already split a long incident report into a Python list called `chunks`. He now wants to ask about one incident ID and get back the pieces that literally contain it, so Claude can answer from them.

That calls for a BM25 store. BM25 is a lexical search algorithm, meaning it matches exact terms, and it is popular in retrieval-augmented generation (RAG) pipelines. In Anthropic's Claude with Google Cloud's Vertex AI course, the Python setup uses the course's `BM25Index` implementation:

```python
# Create a BM25 store
store = BM25Index()

# Add documents to the store
for chunk in chunks:
    store.add_document({"content": chunk})

# Search the store
results = store.search("What happened with INC-2023-Q4-011?", 3)
```

Each chunk goes in through `add_document()` as a dictionary with a `"content"` key, and `search()` takes the question. BM25 treats "INC-2023-Q4-011" as a rare, important term.